A `(+N)` beside a subagent's row in the Claude Code terminal tells you how many descendants of that subagent are still listed. To look closer, open the row: you see the subagent's direct children, its siblings, and a route leading back to `main`. This tree of subagents that spawned other subagents appears under the prompt input, in the subagent panel.